**Q: I'm pretty new to all this. I'd like to try Business API Inbox for WhatsApp with Claude, but my company doesn't have any special WhatsApp number. Do we need one, and are we stuck without it?**

You do need one, but you aren't stuck. The plugin, made by IniTech Software (TimelinesAI), requires a WhatsApp Business API number, and that number has to be connected to TimelinesAI. If you have no such number yet, the plugin's listing in the Claude marketplace says you can set one up in TimelinesAI. With the number connected there, you meet the stated requirement for managing that inbox from Claude.